Four headers and a one-field JSON body are enough to drop all of your app's connections on profile `uprof_01HV9Z` with cURL:

```bash
curl https://api.anthropic.com/v1/user_profiles/uprof_01HV9Z/unlink \
  -H "authorization: Bearer $ANTHROPIC_AUTH_TOKEN" \
  -H "anthropic-version: 2026-10-21" \
  -H "anthropic-beta: user-profiles-search-2026-08-30" \
  -H "content-type: application/json" \
  -d '{"oauth_app_id": "clid_01ABcDeFgHiJkLmNoPqRsTuV"}'
```

The bearer token is the access token of your operator service account, the beta header is required, and the body gives your app's client ID. This request targets the Claude API's unlink endpoint for Linked billing, which is in beta as part of Claude Platform OAuth.